**Q: I assumed everyone listed in our Claude Enterprise organization uses up a seat, even the people I've switched off. Isn't that how it's counted?**

Not for members set to "No seat assigned." On Claude Enterprise plans, that status removes a person's access temporarily, and those members do not count toward the organization's seat limit. They are still part of the organization, but Claude is unavailable to them until someone reassigns them a seat.

Two things follow. An unassigned member on your roster isn't occupying a place in your allocation, and that member can't work in Claude in the meantime. Pending invitations are treated differently: they do count toward the limit.